**Recognizing where AI falls short**

An answer about a recently revised standard may be out of date, which points to a knowledge cutoff date. A suggested book may turn out not to exist, which is a hallucination. The amount of material that fits in view at one time is bounded, a constraint known as the context window. Complex reasoning can also be a challenge. Claude Academy's course AI Fluency for K-12 Educators lists these four issues among the current limitations of generative AI, the kind of AI that produces new text, images and code.